The `resume` option of `ClaudeAgentOptions` in the Claude Agent SDK for Python takes the ID of an earlier session. To resume from a session store, such as the S3 reference adapter, set it together with `session_store`, the option that holds the `SessionStore` instance where the transcript was mirrored:

```python
async for message in query(
    prompt="Continue where we left off",
    options=ClaudeAgentOptions(
        session_store=store,
        resume="previous-session-id",
    ),
):
    ...
```

In this code `store` is the adapter instance, for example your copy of `S3SessionStore`.